**Q: My new MCP tunnel shows "Needs certificate" in the Claude Console. I figured Anthropic would issue that cert for me. What's missing?**

With manual credential provisioning, you supply it. In MCP tunnels on Claude Platform (research preview), the proxy container you run terminates the tunnel's inner TLS, and it does so with a server certificate signed by a certificate authority (CA) under your control. The Console is waiting for that CA's certificate.

Generate the CA, then go to the tunnel's detail page, click **Add certificate**, and either upload the file or paste its contents. In the Docker Compose quickstart the file is `data/ca.crt`; the server certificate `data/tls.crt` is what the proxy uses locally. After the CA certificate is added, the **Needs certificate** badge beside the tunnel's name disappears.